**Worked Example: Two Trips with DirectBooker in Claude**

Consider two travelers who have each added DirectBooker, a hotel search and booking plugin, to Claude. Their trips match the two ends of the range given in DirectBooker's Claude marketplace listing.

The first traveler needs a room near an airport tonight. The listing names this case, "a last-minute airport room tonight," as one the plugin helps with. What this traveler most needs to know is what is open and what it costs, and DirectBooker says it shows real-time rates and availability for every property.

The second traveler is arranging a wellness retreat several weeks out. A resort or wellness retreat booked weeks ahead is the listing's other example. With more time to compare, this traveler can use the criteria DirectBooker describes, which are neighborhood, vibe and amenities, and can look through the photos that DirectBooker says it shows for each property.

Both trips follow the path the listing sets out, which is to discover, compare and book hotels at a destination, and both draw on the same plugin with the same seven tools. Those tools are `hotel-search`, `hotel-details`, `hotel-availability-lowest-direct-rate`, `hotel-lookup-by-name-and-coordinates`, `hotel-lookup-by-google-place-id`, `hotel-photos` and `create-context`. When either traveler settles on a property, the booking is made directly with the hotel on its official website.